`subagents` is one of three members of a `multiagent_20261001` configuration, which appears under `agent.multiagent` in the session object that the beta Managed Agents endpoint Create Session (`POST /v1/sessions`) returns in the Claude API. It reports whether the agent can spawn session threads. With `type: "enabled"`, the agent can spawn them, and the object also carries `inline_agents` and `predefined_agents`. With `type: "disabled"`, spawning session threads is not available to the agent, and the object holds only its type:

```json
"subagents": { "type": "disabled" }
```